Mei maintains an internal Claude Code plugin for a hardware company and likes having its automation packaged together. IT complains that engineers can alter it, since the plugin comes from a remote marketplace and runs from a copy in each engineer's `~/.claude/plugins` directory. She doesn't want to unbundle it.

She can keep the hook in the force-enabled plugin and still make it harder to edit. The setup has three steps:

1. On each machine, deploy the plugin's marketplace to a directory that only an administrator can write to, parent directories included.
2. Declare that directory by absolute path in the managed `extraKnownMarketplaces` setting.
3. List the plugin in the marketplace by relative path, so Claude Code runs it from there.

Any Node.js packages must be installed manually in the plugin's folder, and if `strictKnownMarketplaces` restricts marketplaces, the directory must be on that list.